`GET /v1/sessions/{session_id}/events` returns the event history of a Claude Managed Agents (beta) session, and two event types never show up in it: `event_start`, which announces a previewed event, and `event_delta`, which carries incremental text. Each session thread's event history omits them as well. Both types are never persisted, so the live stream is the only place where a client can observe them.